**Wouldn't it be simpler for the TRES validation skill to grab balances and positions in one `internalAccount` query? I assumed a single round trip would be fine.**

It is not fine for large organizations. According to the `tres-asset-balance-validation` skill in the TRES Finance plugin for Claude Code, the TRES GraphQL `internalAccount` query times out for large orgs when it requests both `balances` and `positions`. The skill therefore splits the work into two separate queries. The first uses `internalAccount` to fetch wallets and balances only, with no positions. DeFi positions are fetched afterward through the dedicated `getStatelessWalletsPositions` query, which returns current positions only.